For Information Security Management, the credential that Anthropic holds for commercial products like the Anthropic API and Claude for Work is ISO 27001:2022. A person checking which Anthropic credential addresses that subject should look for this exact designation, including the 2022 suffix. Anthropic describes itself as committed to the safety and security of its users' information, and it handles requests for copies of compliance documentation through its Trust Portal.